A job queue at a moving company puts each failed Claude request back at the end of the line. One morning the same forty quote-letter jobs have circled for hours, each failing with 429, and the queue has no rule for stopping.

Not every 429 from the Claude API is a short-lived rate limit. When an organization reaches its usage tier's monthly spend cap, the API also answers 429 `rate_limit_error`, with no `retry-after` header, and requests keep failing until access resumes. Sending them again changes nothing.

The fix is a ceiling on retries after a 429: count attempts per job and park the job once it hits the limit. On the Messages API, the queue can stop sooner, because the spend-cap response carries `error.details.error_code` set to `enforced_spend_limit_reached`. Claude Managed Agents omits that code, so there the attempt ceiling is what ends the loop.